The `bedrock-mantle` and `bedrock-runtime` endpoints of Amazon Bedrock each have their own client and gem dependency in the Anthropic Ruby SDK. `Anthropic::BedrockMantleClient` talks to the `bedrock-mantle` endpoint and requires `aws-sdk-core`. `Anthropic::BedrockClient` works with the `InvokeModel` API on the `bedrock-runtime` endpoint and requires `aws-sdk-bedrockruntime`.